# Briefing: What Happens When `build-agent` Finishes

**Subject.** `build-agent` is a skill in Anthropic's Small Business plugin (GitHub repository anthropics/knowledge-work-plugins). It converts a repetitive manual task into a reusable skill for a business owner.

**Before the handover.** Claude is told not to skip the test run of the skill it has built. The stated reason is practical: if a skill has never been tested, the owner goes on checking it manually forever, and nothing is saved.

**What the owner has afterward.** The result of a build is a named skill that the owner can trigger or put on a schedule.

**Follow-ups Claude may offer.** Each one is identified by a phrase the owner can say.

1. "connect to my ERP" is the `build-connector` skill. It is the natural next step when the new skill hit a tool that isn't connected, and it turns the missing system into a working source.
2. "brief me" folds the new skill's output into the daily picture.
3. "Monday brief" applies if the new skill should feed the weekly picture.

**Limits on those offers.** Claude is instructed to offer no more than three follow-ups. It is also told to skip any offer that the owner has already declined in the same session, so a suggestion turned down earlier in the conversation is not raised again at the end of the build.